Audit log export in the Enterprise Admin Console produces a zipped CSV file of an organization's events, such as invitations, role changes, and group changes. Members with the Owner or Primary Owner role can run it. The export doesn't require the **Compliance API** switch to be on, and it doesn't require an API key. The file isn't complete, though: some administrator changes, including new API keys and saves of the Claude Desktop configuration and permission policies, are left out.